**Agent and environment are created. What should my Python app do on each invocation of a conversational or Outcome Claude Managed Agents agent?**

Load the saved agent and environment IDs from config or environment variables, then create a session, which is one run of the agent. The Python SDK call has this shape:

```python
sessions.create(agent=AGENT_ID, environment_id=ENV_ID,
                async_tools={"type": "enabled"},
                resources=[...], vault_ids=[...])
```

Open the event stream before sending the kickoff event, then loop until the terminal gate: `session.status_terminated`, or `session.status_idle` with a `stop_reason` other than `requires_action`. One such reason, `budget_reached`, ends the loop without being terminal, since changing or removing the budget resumes the session. Watch live at `https://platform.claude.com/workspaces/default/agents/sessions/{session.id}`, swapping `default` for your workspace slug.